Mei runs a server that holds a publisher's book manuscripts. To keep remote users from altering them, she set the server's file-transfer service to read-only. Now an editor tells her that Claude fixed a batch of typos in those very files.

The editor used a Claude Desktop SSH session, in which Claude Code runs on the remote machine and reads and edits files directly there. Mei's limit is the `-R` option for read-only access, one of the SSH server's `Subsystem sftp` options. File access outside the server's SFTP service bypasses those options, so `-R` had no effect on Claude Code's edits. Some files that Claude Desktop reads, saves, and transfers also don't go through the SFTP service.

The SFTP log misses the same activity. To see what a session reads or writes, Mei can audit file access on the machine itself, for example with `auditd` on Linux.